**Q: My understanding is that peak integration output is "calculated data" in ASM, since software computed it. Is that how the instrument-data-to-allotrope skill classifies it?**

No, the skill classifies it as processed data. The field classification guide of the instrument-data-to-allotrope skill (Bio-Research plugin, anthropics/knowledge-work-plugins) says a value that results from an algorithm or processing method applied to raw data goes in `processed-data-aggregate-document` of the Allotrope Simple Model (ASM). Peak integration and cell classification are its examples of such algorithms. The parameters used by the processing are recorded as well, in `data-processing-document`. The calculated-data category, `calculated-data-aggregate-document`, is for values computed from other measurements in the analysis.